**Why are our locked-down Windows devices contacting DigiCert when Claude Desktop on 3P runs, and can we block it?**

Those requests are certificate checks. On Windows, Claude Desktop on third-party (3P) has Windows ask DigiCert whether the certificates that signed the app have been revoked. The check still happens under the Locked down security profile, the example configuration for air-gapped or maximally restricted environments.

You can block these requests. If you do, set your firewall to reject them immediately. The app then runs without the revocation check, so blocking means giving up that verification of the app's signing certificates.